# Code Review: A PDF Summarization Script Using the Anthropic Python SDK

The submitted code, compared against the Claude Cookbook guide "Summarization with Claude" (August 7, 2024):

```python
import anthropic
import pypdf

api_key = "ANTHROPIC_API_KEY"  # real key typed here
client = anthropic.Anthropic(api_key=api_key)

def load(pdf_path):
    with open(pdf_path, "rb") as file:
        reader = pypdf.PdfReader(file)
        return reader.pages[0].extract_text()

def answer(response):
    return response.content[0].text
```

**Client.** `anthropic.Anthropic(api_key=api_key)` is the correct construction, and adding the key directly works. For a key that stays private, move it to a `.env` file and load it with `from dotenv import load_dotenv` followed by `load_dotenv()`.

**Extraction.** Binary mode and `pypdf.PdfReader(file)` are right, but only the first page is read. Loop over all pages and collect them in one string:

```python
text = ""
for page in reader.pages:
    text += page.extract_text() + "\n"
```

**Missing stages.** Extraction is just the first part of data preparation. The text should also be cleaned and made ready for input to the model before Claude summarizes it. When the input is pasted text and not a PDF, the step can be skipped by defining `text = <text blob>`.

**Reading the response.** `answer` needs a change. `response.content` is a list of blocks, and with current Claude models the first one may be a thinking block, not the summary. Filter on block type and join the text:

```python
text_blocks = [block.text for block in response.content if block.type == "text"]
return "".join(text_blocks)
```

Joining also preserves the full answer when more than one text block is present, which indexing a single position would not.